**Grant checkboxes are greyed out in the Claude Enterprise role editor. Why?**

Your account can't change them. In a Claude Enterprise organization, only an Owner or Primary Owner can assign grants to custom roles. A grant is a program that Anthropic issues to your organization after approving its application, and its checkbox sits in the Grants section of a role's Models tab.

To confirm the cause, hover over one of the grey boxes. If you see "Only organization owners can change which grants this role has," ask an Owner or Primary Owner to check the box for the grant and save the role.